**Q: What checks does a theme go through in synthesize-research before it becomes a finding?**

In the thematic analysis method of the synthesize-research skill, part of Anthropic's product-management plugin, candidate themes pass through theme review and then theme refinement. Theme review checks the themes against the data with three questions: does each theme have sufficient evidence, are the themes distinct from each other, and do they tell a coherent story? Theme refinement then defines and names each theme clearly, with a 1-2 sentence description of what it captures. After those two steps comes the report, where the themes are written up as findings with supporting evidence.